**Resumption tokens: basically permanent little IDs, right?**

Neither half of that is safe to assume. In Resumable Messages, a Claude API beta enabled with the header `resumption-2026-10-08`, the token that resumes a paused turn has a lifetime and a size, and both belong to the feature's request limits.

You receive the token in `stop_details.resumption` when its type is `available`. In a stream, it arrives inside the `message_delta` event:

```json
{"type": "available", "token": "Er0BCkYIBxgC..."}
```

That example is truncated, so it says nothing about real length. Look up the size limit before you choose where to keep the token, and look up the lifetime before you let a user press "continue" long after the pause.